The clinical-trial-protocol-skill in Anthropic's anthropics/healthcare repository has a `description` field that says when the skill should be used. It lists four user phrases: "Create a clinical trial protocol", "Generate protocol for [device/drug]", "Help me design a clinical study" and "Research similar trials for [intervention]". The description names one further situation that is not tied to a phrase, which is developing FDA submission documentation for investigational products.